Batches handle schema compilation errors through retries by the Claude API. If a batched request with a JSON output schema meets the compilation rate limit (the organization's share of compile time is used up) or an overload while the API is busy compiling schemas, the API tries the request again. It continues doing so until the batch expires.